Anyone who wants to see what a generated Claude Code productivity report looks like before running the prompt can read a saved example. The Claude Code ROI Measurement Guide (the claude-code-monitoring-guide repository) keeps a report produced by its ROI report generation prompt, the one that uses Claude Code's Linear MCP integration. That example is stored as sample-report-output.md.